**Q: I assumed Claude's per-user analytics covered only chat. Do I need a separate report for each product our people use?**

No, one call covers them. Each row from the Claude API's beta List User Activity endpoint (`GET /v1/organizations/analytics/users`) breaks a user's activity out by product:

- `chat_metrics` holds Claude.ai activity.
- `claude_code_metrics` holds Claude Code activity.
- `cowork_metrics` holds Cowork activity.
- `design_metrics` holds Claude Design activity.
- `office_metrics` holds Office Agent activity.
- `science_metrics` holds Claude Science activity.

Every row also carries `web_search_count`, the number of web searches performed. That field sits at the top level of the row rather than inside a product object. The endpoint is open to organizations on a Claude Enterprise plan and requires an API key with the `read:analytics` scope.